**`autoModeEnabled` in a Claude apps gateway policy**

`autoModeEnabled`, set to `false` in the `desktop` block of each policy that serves the devices, is how to avoid the model provider's Auto mode review on devices that a Claude apps gateway configures. The Claude apps gateway is the gateway server included with Claude Code. The change turns Auto mode off in Claude Desktop for everyone that the policy serves. In Claude Desktop 19.28495.1 or later, sessions in the Claude tab in **Manual** mode still ask for the review.